Hundreds of distinct activity types flow through the organization activity record in Anthropic's Compliance API, and a request can narrow them down in four ways: by activity type, by the actor involved, by organization, or by when the event happened. The last option sets a window on `created_at`. In the Activity Feed, that window is written with sub-parameters joined by a dot, namely `created_at.gt` and `created_at.gte` for the lower bound and `created_at.lt` and `created_at.lte` for the upper bound.